**Worked example: reconciling vault counts after a test cleanup in Claude Managed Agents**

A vault in Claude Managed Agents is the collection of third-party credentials associated with one end user, and sessions reference it by ID. Vaults are in beta and require the beta header `managed-agents-2026-04-01`.

A team created ten vaults while testing and now cleans up five of them. Three belonged to pilot users whose history the team wants to keep, so each is archived:

```
POST /v1/vaults/{id}/archive
```

One call per vault is enough, because archiving cascades to every credential inside. The secrets are purged and the records are retained for auditing. The other two vaults were throwaways, so the team deletes them. Deletion is a hard delete that leaves no record.

Listing the vaults afterward gives two different totals across all pages of results:

| List request | Vaults returned | Reason |
| --- | --- | --- |
| Default | 5 | Archived records are excluded |
| With `include_archived=true` | 8 | Five active plus three archived |

Neither request returns ten, since the two deleted vaults are not retained. Had the team needed an audit trail for those two, archiving was the operation to choose. List results are paginated with the newest first, so a script that counts vaults has to read every page, and the earliest test vaults arrive last.

One pilot user still had a session running during the cleanup. That session continues after its vault is archived. Any future session that passes the archived vault's ID in `vault_ids` fails, so the team removes the three IDs from the lookup table its app uses at session creation.